**How should I structure the Python code that runs once a streamed Claude tool block finishes?**

Use `try`/`except`/`else` in the handler for `content_block_stop`. In the manual accumulation pattern with the Anthropic Python SDK, `tool_inputs` maps each `event.index` to the concatenated `partial_json` fragments of that tool call:

```python
import json

def on_block_stop(event, tool_inputs: dict[int, str]):
    raw_input = tool_inputs[event.index]
    try:
        parsed = json.loads(raw_input)
    except json.JSONDecodeError:
        print(f"Invalid tool input: {raw_input}")
    else:
        print(f"Tool input: {parsed}")
```

Only the parse sits inside `try`. The `except json.JSONDecodeError` branch treats the raw string as invalid tool input, and `else` works with the parsed value. The failure branch is reachable under fine-grained tool streaming (`eager_input_streaming: true`), because the Claude API does not validate the fragments before sending them.